Connecting an evaluation to an MCP server that was started separately, over SSE or HTTP, calls for the server's address and any headers to send, such as an authorization header. Headers are written in `'Key: Value'` format. The mcp-builder skill's `evaluation.py` script, in the anthropics/skills repository from Anthropic, accepts the address through `-u`/`--url` and the headers through `-H`/`--header`.

```bash
python scripts/evaluation.py \
  -t sse \
  -u https://example.com/mcp \
  -H "Authorization: Bearer token123" \
  -H "X-Custom-Header: value" \
  evaluation.xml
```